**Our claude.ai admin key: when does it run out?**

*Question:* I'm setting calendar reminders for credential expiry. We have an admin key from claude.ai that a script uses to manage our Claude Enterprise organization. How long before it stops working?

*Answer:* There is no expiry date to put on the calendar. That credential is an Enterprise Admin API key, the key a program uses to manage a Claude Enterprise organization through APIs such as the Admin API and the Compliance API, and it doesn't expire. If you want it changed on a schedule, you have to replace it yourself: create a new key, move the script to it, confirm that the script's calls succeed, and delete the old key on the API settings page in claude.ai.